Claude for Outlook is removed through the Apps page in Outlook on the web and Outlook on Windows. Select More Apps on the navigation bar or All Apps on the ribbon, then Add apps. On the Apps page, select Manage your apps, find Claude, select More options, then Remove. Classic Outlook varies: depending on version or account type, the button after All Apps reads Add Apps or Get Add-ins. Get Add-ins opens the Add-Ins for Outlook dialog in place of the Apps page, and Claude is removed in that dialog.